A consultant configures Claude for two clients. One uses ordinary commercial Microsoft 365, and the other's tenant lives in a US Government cloud. She wonders whether one setup works for both.

It does not. In Claude Desktop on 3P (third-party), the bundled Microsoft 365 connector is a `managedMcpServers` entry with `server` set to `microsoft365`. Its `azureCloud` attribute selects the Microsoft cloud used for sign-in and for Microsoft Graph. The accepted values are `global`, `us-gov-high` and `us-gov-dod`.

For the commercial client she uses `global`. For the government tenant she picks the value that matches its cloud:

```json
"azureCloud": "us-gov-high"
```

US Government clouds need the organization's own app registration, so that client has to register an app. The entry still requires `tenantId`, the Entra directory ID, and `clientId`, the OAuth app client ID.